In a design review for a catering company's kitchen assistant, someone marks the security question as finished because the link from Claude Enterprise to the recipe-costing MCP server opens no inbound ports.

The link is an MCP tunnel in Claude Enterprise, and it is true that its tunnel stack needs no inbound firewall rules. The tunnel's security model, however, has two halves: what a tunnel protects, and what remains. A tunnel alone does not cover everything, so the review should list the remainder too.

The company's own network offers an example. If a forward proxy intercepts TLS and inspects all of the stack's connections, it can read both the connect token and the setup token, and it can send its own requests to the MCP servers. The other choice is to exempt `elm.relay.anthropic.com` and `maple.relay.anthropic.com` from interception, only for the stack's egress addresses.